Which parts of a working Claude request have to go before it is queued for asynchronous processing? Images, tool definitions and caching can stay, along with most other Messages API features. Remove `stream`, `speed`, `fallbacks` and any `max_tokens: 0`. Take out async tool use as well, that is, the wait tool and a `status` set on a `tool_result`. A Java SDK builder may still offer methods for the four settings, which doesn't make them permitted. These are the restrictions on requests in the Message Batches API.